**What type do I name for a function that only accepts user turns?**

Last time I used the Anthropic SDK there was one `MessageParam` for everything, so I validated the role by hand.

**Answer:** Name `UserMessageParam`. The SDK versions for Claude API version `2026-10-21` give every role its own type, and `MessageParam` is the union of them:

| Role | Type | Beta type |
| --- | --- | --- |
| user | `UserMessageParam` | `BetaUserMessageParam` |
| assistant | `AssistantMessageParam` | `BetaAssistantMessageParam` |
| system | `SystemMessageParam` | `BetaSystemMessageParam` |

`BetaMessageParam` splits into the three in the last column. The split doesn't alter the requests: the SDK sends messages with the same fields and values as earlier versions did.